An advisor, in a two-model Claude design, is the frontier model that a cheaper executor consults on hard decisions while the executor runs the loop. The arrangement pays under two conditions: the capability gap between the models is wide, and the executor really does consult. The second is fragile. Lowering effort can take a pairing from consulting on most tasks to almost none, and it then scores below the executor alone. Gating the consult well takes a cheap signal, since asking the executor to spot hard cases demands the judgment it is missing.